**Checking adoption and health of a published plugin**

Once a plugin is live in the Claude directory, its developer typically wants to know how many accounts have installed it and use it, which version they run, and whether loading and MCP server responses are free of errors. The developer portal answers these questions for the people who can submit to the directory. The figures are on the **Usage** tab of the published plugin's page.